A `flagged_messages:read` rule in Workload Identity Federation mints tokens for one Safety Cases API endpoint on Claude Platform, the one that reads a flagged message from any workspace in the organization. Three requirements apply to the rule:

- Its service account needs the `admin` organization role.
- An organization admin must create it in the Claude Console.
- Only an organization admin can edit it or change its issuer's signing keys.